**Q: I never really got the parol evidence rule in class. Can I learn it just by drilling cards with the law-student plugin until it sticks?**

The flashcards skill says that isn't its job. In the law-student plugin of Anthropic's claude-for-legal repository, `/law-student:flashcards` does not teach you the rule, because cards are for drilling what you have already studied.

When a card is consistently wrong, the skill's position is that "the problem is upstream", meaning it lies in your grasp of the material and not in the amount of drilling. It points to two remedies: use `/law-student:socratic-drill`, the plugin's skill that questions you and pushes back on sloppy reasoning, or re-read the material the card came from.